**`ANTHROPIC_FOUNDRY_BASE_URL` in Claude Code**

`ANTHROPIC_FOUNDRY_BASE_URL` is the environment variable that gives Claude Code a full Microsoft Foundry endpoint URL. It is the alternative to `ANTHROPIC_FOUNDRY_RESOURCE`, which takes only a bare resource name. Claude Code accepts one of the two variables, never both, so switching to the URL form means setting `ANTHROPIC_FOUNDRY_BASE_URL`, removing `ANTHROPIC_FOUNDRY_RESOURCE`, and restarting Claude Code.

```text
ANTHROPIC_FOUNDRY_BASE_URL=https://my-resource.services.ai.azure.com/anthropic
```